**Q: I want to pause a Managed Agents memory store for a month. I figure I'll archive it now and unarchive it later. What happens to sessions already using it?**

Archiving won't work as a pause, because there is no unarchive. For Claude Managed Agents memory stores (public beta, persistent collections of text files called memories), archiving is permanent. Once a store is archived, it can't be attached to new sessions, the store itself can't be updated, and its memories can't be created or updated.

Sessions that already have the store attached keep their attachment. However, the store rejects new memory writes, so those sessions can no longer save what the agent learns into it. If you expect to use the store again next month, leave it unarchived.